Hana is building a replay viewer for a long research-agent session. Her database holds 503 rows for it, yet the viewer lists 18 messages, and she suspects a bug.

This is expected in the Claude Agent SDK. Her rows come from a `SessionStore`, an adapter that mirrors transcripts to external storage. The TypeScript function `getSessionMessages({ sessionStore })` returns the linked message chain that the agent would see on resume. After auto-compaction, earlier turns are replaced by a summary, so that chain can be far shorter than the stored entries.

For the full raw history, including pre-compaction turns and metadata entries, she calls her adapter's `load` method directly:

```typescript
const key: SessionKey = { projectKey, sessionId };
const entries = await store.load(key);
```

Here `store` is her adapter, and the result is an array of entries or `null`.